A company selling a contract-drafting tool pays for all its customers' Claude usage, then rebuilds each customer's share in a spreadsheet for invoicing. Several customers already have Claude accounts and would rather see the charges there.

Linked billing, a beta feature of Claude Platform OAuth, lets a customer pay for Claude API usage in a product through their own Claude organization. Before pitching it, the developer should ask each customer how they pay. The customer qualifies only when their organization pays Anthropic directly for API usage, with prepaid credits or invoiced billing. Two groups are out: organizations billed through the AWS, Google Cloud, or Azure marketplace, and organizations holding only a Claude subscription without Claude API access of their own. The drafting tool can still serve those customers by sending their requests as ones it pays for itself.